An engineering manager, Ingrid, notices teammates using Claude Code with personal claude.ai accounts. She wants only company accounts accepted, so she commits the company's organization ID to the repository's `.claude/settings.json`. Personal logins keep working.

The key she used, `forceLoginOrgUUID`, is the right one, but it sits in the wrong place. It may go in any settings file. In a file that isn't a managed source, though, Claude Code doesn't check which organization a login belongs to, and a single UUID there pre-selects the organization during login without enforcing it.

To require claude.ai account logins to belong to a listed Anthropic organization, her administrator must set the key in a managed source, for example `managed-settings.json`:

```json
{
  "forceLoginOrgUUID": "xxxxxxxx-xxxx-xxxx-xxxx-xxxxxxxxxxxx"
}
```